The monthly bill for a survey coding tool climbs after its team moves to a Claude 5 model, although the request code and the number of survey answers are unchanged. The earlier model had thinking off by default. Claude 5 and later models think by default, meaning that they can reason before answering, and the Claude API bills thinking as output. Code carried over from a model where thinking is off by default therefore pays for thinking on these models. The team can lower the effort setting and measure the result. Each response reports its thinking share in `usage.output_tokens_details.thinking_tokens`. Recording that field on a sample of survey answers before and after the change shows how much thinking the requests use and how much the lower effort removes.